A platform engineer named Wei inherits a script that vets shell commands before Claude Code runs them. For safe commands it prints valid JSON with a `permissionDecision` of `"allow"`, but a leftover line makes it exit with status 2. Every command is refused, and Wei wonders why the approval is ignored.

For a Claude Code hook, exit code 2 is a blocking error. When the hook also prints JSON that passes schema validation, Claude Code still reads those output fields, but an `"allow"` value cannot override the block and the action does not go through. Wei's fix is to exit 0 on the approval path, since 0 is the code intended for JSON control.

Two events go further: on `Elicitation` and `ElicitationResult`, the `hookSpecificOutput` of a hook that exits 2 is ignored. JSON setting `continue: false` follows its own rule on events such as `Stop`.